Codename goose, Block's AI agent powered by Claude in Databricks, was actively used by around 4,000 of Block's 10,000 employees at the time of Anthropic's case study. Adoption spanned 15 different job profiles, among them sales, design, product, customer success and operations, so use of the agent reached well beyond the engineering work it was first built for.